The color #D97757 is Anthropic's own Claude-interaction accent, which is why a terracotta or warm-clay accent near it reads as a tell on a user's brief. It often appears with a warm cream background near #F4F1EA and a high-contrast serif display. Two other looks recur as well: near-black with one bright acid-green or vermilion accent, and a broadsheet style of dense newspaper-like columns, hairline rules and zero border-radius. These are three of the five traits that AI-generated design currently clusters around, according to the frontend-design skill in anthropics/claude-plugins-official.